**My workspace shouldn't be exporting to a shared telemetry destination anymore. I'm not an org admin. Am I stuck waiting?**

Possibly not. In the Claude Console, you can remove a workspace from an OpenTelemetry destination, or add it, if you have the developer role in the organization, you hold the Workspace Admin role in that workspace, and the destination's Workspaces setting is **Selected** (it covers only chosen workspaces).

On the OpenTelemetry settings page, set the **Workspace** filter to your workspace, then open the **More actions** menu in the destination's row.

Claude Platform on AWS works differently. Its Console has no Workspace Admin role, so your IAM policy determines who can add a workspace to a destination or remove it.